A principal investigator worries that the closing part of his protocol will drift from the design and visit schedule he approved earlier. The clinical-trial-protocol skill in Anthropic's anthropics/healthcare repository addresses this with required reading before Sections 8-11 are written. Claude reads the protocol template, focusing on Sections 8-11. It also reads `waypoints/02_protocol_foundation.md` and `waypoints/03_protocol_intervention.md`, the files holding the earlier sections, to understand the existing context. Particular attention goes to study design, endpoints, population and the Schedule of Activities, which assessment timing refers back to. Claude is told to internalize the template structure, the content depth targets, the sample size results and two quality principles: "comprehensive over brief, specific over generic."